A managed device running Claude Desktop on a third-party deployment can shift to another configuration when a user signs in to Claude.ai with an organization that configures the app in the Admin Console. From then on, including later launches, the device mostly follows that organization's settings. Listing organizations under `forceLoginOrgUUID` in the MDM (mobile device management) profile restricts the move to them. Keeping the profile in charge is the job of `disableDeploymentModeChooser`, which has this effect when set in the profile and not when only a bootstrap server sends it.